**Use the Inspector's receiver**

**Use the Inspector's receiver** is an option on the subscribe form of the Events tab in the MCP Inspector web client. It fills in the webhook callback so that the MCP server delivers to the Inspector itself. The option needs a webhook public address, the `https` URL of a tunnel to the UI port; without one, the form displays **Set a public address…** in its place. Existing subscriptions don't follow a change of address, so unsubscribe and subscribe again after changing it.